Three associates split a seller's folders between them, and the combined issues list reads like three different documents. Their team lead keeps a note of prompt wording that she emails around, and nobody uses it the same way.

A custom skill in Claude Cowork replaces that note. During a diligence task she tells Claude her rules, such as the summary format and the provisions flagged on every deal, and then prompts:

```
Make what we've done in this task so far into a skill called /data-room-review.
```

She reviews the skill and saves it if Claude hasn't already. From then on it runs with her standards, carrying her request list, summary format, and flagged provisions. Sharing /data-room-review with the corporate team means everyone runs the data room the same way, and the issues list reads consistently whoever picks up a folder.